**Playground under CMEK: what do we lose?**

Two features and one behavior. In a workspace that uses your customer-managed encryption key (CMEK), the Playground in the Claude Console has **History** and **Share** turned off, and new prompts and responses aren't saved in the browser. The change is tied to the workspace, so it applies to members working in one that uses the key. In practice, someone refining a prompt there should copy any version worth keeping to another place, because neither History nor the browser will hold it, and Share won't be available for passing it to a teammate.